A contributor writing a tool that touches files in anthropics/anthropic-sdk-python has three requirements to meet, all set by the repository's CLAUDE.md. Reads and writes deal in exact bytes. Blocking work on an async path is handed to a thread, and `run_sync` is the function for doing that. Finally, the I/O itself is routed through `_secure_fs.py`.